**The `No LLM gateway` messages**

Two Claude Code background session errors begin with `No LLM gateway`:

- `No LLM gateway: a gateway set in your shell isn't passed to a session opened from another folder`
- `No LLM gateway: opened from another folder · respawn from <folder>`

Both report one behavior. An LLM gateway that you set in your shell does not reach a background session opened from another folder. The second wording says to respawn from the folder that it names in place of `<folder>`.